Some services that Claude Science (beta) works with need an API key, and typing that key into a message to Claude is the wrong way to supply it. There are two proper places to enter it. One is the card shown beneath Claude's reply. The other is the settings page that names the sites eligible for a saved key, found at **Settings > Capabilities > Credentials**. A key can be saved only for a site that appears there.